**Our batch pipeline has been on Claude Sonnet 4.6 for a while. Would upgrading to a Sonnet 5 model raise the bill per token?**

It would lower it. Through the Batch API, which processes requests asynchronously at half price, Claude Sonnet 4.6 costs $1.50 per million input tokens and $7.50 per million output tokens. Claude Sonnet 5.6, Sonnet 5.5 and Sonnet 5 are each priced at $1 input and $5 output per million tokens.

Older Sonnet models offer no per-token saving. Claude Sonnet 4.5 and Claude Sonnet 4 are listed at the same $1.50 / $7.50 as Sonnet 4.6, and both are retired: Sonnet 4.5 except on Amazon Bedrock's `bedrock-runtime`, and Sonnet 4 except on Claude Models on Google Cloud (Google managed).